**Teammates who forget to tag**

Yusuf administers an internal IT help channel in Slack. Employees post clear requests but rarely mention Claude, so he has been replying under each post to add the tag himself.

Claude Tag already picks up untagged posts when it judges that a reply is warranted. Yusuf can influence that judgment with a rule saved to channel memory, the information Claude keeps about a channel:

```text
@Claude remember for this channel: treat every top-level post as a task and pick it up without waiting for a mention.
```

Claude weighs this rule when deciding whether to respond, so employees don't have to remember the tag on posts with a concrete ask. The rule isn't a guarantee. Claude may not respond when a post doesn't specify a need, or when a teammate has already claimed the task.